**Q: A Mac user says the files she kept inside a plugin's folder for Claude Desktop have vanished. Anywhere I can look?**

Try this folder on her Mac:

```
~/Library/Caches/claude-hostloop-plugins
```

For third-party (3P) deployments, Claude Desktop v20.24353.0 (2027-01-05) changed copies of plugins on Macs that were last used before January 15 so that they stayed in that folder until March 15. The release named it as the place to look when a user misses files that they kept in a plugin's folder. Both dates matter: the change covered copies last used before January 15, and it kept them there until March 15.